Developers who want to see how a generator/evaluator loop works inside, or who want a harness fitted to their own project, can study its building blocks in readable form. The mechanisms underlying Claude Code's `/goal` command are available as a set of short hooks plus one subagent in the GitHub repo anthropics/cwc-long-running-agents. The repo's README does not pick a winner between the two routes: its advice is to try the in-product features as well as a custom harness and judge which suits the workflow.